**Q: I heard there's no official Rust client for Claude, so I was going to write this service in Go. Still true? And what's the Go module path?**

An official Rust client exists, though it is in beta. The Anthropic Rust SDK is the `anthropic` crate on crates.io, latest version `0.5.0`. It is an async client with typed requests and typed errors. If you stay with Go, the Anthropic Go SDK lives at `github.com/anthropics/anthropic-sdk-go/v2`, latest version `2.27.0`. Keep the `/v2` suffix, which is part of the path. The Go SDK uses context-based cancellation and functional options. Of Anthropic's eight client SDKs for the Claude API, Rust is the one marked beta, so factor that status into your language choice.